**Entry point of `client.rb` in the Ruby MCP tutorial**

The entry point of `client.rb`, the Ruby Model Context Protocol (MCP) tutorial client, reads the server script path from `ARGV[0]`. With no argument, it prints a usage line and exits with status 1. Otherwise it connects to the server first. `ANTHROPIC_API_KEY` is validated only after that, and a nil or empty key ends the program with instructions to `export ANTHROPIC_API_KEY=your-api-key-here`.

```ruby
if ARGV.empty?
  puts "Usage: ruby client.rb <path_to_server_script>"
  exit 1
end

client = MCPClient.new
```